**Q: One of my guys forgot to clock out, but he works about the same shift every day. I assume Claude should just plug in his usual end time when I use the payroll skill in Anthropic's Small Business plugin?**

No. The payroll-prep skill tells Claude never to fill in a missing clock-out with an estimate, and calls doing so "the single most damaging thing this skill could do." Its example of the mistake is:

```
Marcus, Thursday: 6:40 AM – 3:10 PM (estimated out, matches his usual)
8.0 regular hours
```

A filled-in punch produces a paycheck that looks completely normal, so nobody checks it. When the guess is low, someone worked for free. When it is high, the owner overpaid and will never know.